**Q: One of my MCP servers sometimes asks for input partway through. Can my TypeScript agent host deal with those requests in code?**

Yes. An MCP (Model Context Protocol) server's request for input is called elicitation, and version 0.2.76 of the Claude Agent SDK for TypeScript added support for handling it programmatically. That release introduced MCP elicitation hook types together with a system message named `SDKElicitationCompleteMessage`.

The same 0.2.76 release made a separate addition that is also aimed at hooks and SDK consumers: the input of the `ExitPlanMode` tool gained a `planFilePath` field. Both features require version 0.2.76 or later of the SDK.